A caterer notices that this month's cash outlook differs from the one he saw four weeks ago and wants to know what changed. While his books were being reconciled, a supplier bill that had been entered twice was removed with his confirmation. The close-month skill in Anthropic's small-business plugin covers this in Step 2, where the cash-flow-snapshot skill refreshes the 30/60/90-day forecast off the closed books. If the close surfaced something that moves the forecast, Claude is told to call out the delta, meaning the difference, against last month's forecast. The skill gives two examples of such findings: a duplicate vendor charge removed, and a settlement finally matched. The caterer's double entry is the first kind, so the difference from last month's forecast is to be stated in the output.